A line that starts with `PostToolUse:Bash says:` in a TypeScript Agent SDK message stream shows which hook produced the text, because each line of a hook's `systemMessage` gets the hook's name as a prefix. Claude Code can pass such output along this way from v2.1.227 onward. It arrives as a system message with the subtype `"informational"`, which is the `SDKInformationalMessage` type, and its `content` should be displayed as plaintext.